**Which fields of `workflow_run.created` can be empty, and who writes the names?**

*Typing this Claude Managed Agents event for our client. Also, one run's name reused words from my prompt, which surprised me.*

In the Claude Managed Agents beta, `workflow_run.created` announces a workflow run, an execution of a program the agent wrote. Its `phases` list of named stages is always present, though it can be empty. A `description`, on the run or on a phase, is `null` when the workflow gives none (Python and Rust `None`, Ruby `nil`, Java `Optional.empty()`, Go `""`).

The echo of your prompt is expected. Names and descriptions of the run and its phases are text the model wrote, so they can repeat words from your request. A run's `name` can also be one that the server assigned.